**Q: Evaluation needs no model call, so I can run my new ruleset version against fields I already extracted, right?**

Not if the new version adds a derived field. In the Python pipeline from the Claude Cookbook guide "Content policy enforcement with Claude", a derived field is a judgment the model makes during extraction, so earlier extractions do not contain a newly added one. Re-extract against the new version's derived fields, then evaluate:

```python
fields_v2 = extract_fields(submission, schema, active_v2["derived_fields"], image_path=img_path)
print(evaluate(active_v2["rules"], fields_v2, context).explain())
```

Here `active_v2` is the new ruleset and `context` holds placement details such as `state`. The guide does this after adding `signup_bonus_over_1000`. Changing only the placement context is different: the same fields can be evaluated for another state with zero model calls.